`response.model_fields_set` separates a missing field from a null field in the Anthropic Python SDK. The check is needed because a documented response field reads as `None` in both cases: when the Claude API returned `null`, and when it didn't return the field at all. For a field whose value is `None`, absence from `model_fields_set` means missing, and presence means null.

```python
response = client.messages.create(
    model="claude-opus-5-6",
    max_tokens=1024,
    messages=[{"role": "user", "content": "Hello"}],
)
if response.stop_sequence is None:
    if "stop_sequence" not in response.model_fields_set:
        print("field was not in the response")
    else:
        print("field was null")
```